**Skip the Claude Code IDE extension install for one session, without editing config?**

Set the environment variable `CLAUDE_CODE_IDE_SKIP_AUTO_INSTALL` to `1` for that session. Claude Code then skips installing its IDE extension, even when the global config key `autoInstallIdeExtension` is `true`, which is that key's default.

```bash
CLAUDE_CODE_IDE_SKIP_AUTO_INSTALL=1 claude
```

The variable is a per-session override. For a lasting change, set `autoInstallIdeExtension` to `false` in `~/.claude.json`. That stops the `/ide` command from installing the extension in a running VS Code, Cursor, or Devin Desktop when you run it from an external terminal.